Fatima upgraded to Claude Max and noticed that the plan comes with a monthly allotment of API credits. When she hits her weekly limit in Claude Code, she figures those credits will carry her through the rest of the week, either directly or by paying for extra usage.

They won't. The monthly API credits included with the Max plan and with the Ultra plan can't be used in Claude Code or in the Claude apps. The restriction extends to usage credits, the option that lets subscribers continue after reaching a limit, so the included monthly credits can't fund those either.

To keep coding past her limit, Fatima can enable usage credits, switch to a Claude Console account and purchase API usage credits, consider upgrading to Ultra if this keeps happening, or wait until her limits reset.